**Q: Coming from caches where a TTL means the entry gets wiped: is the expiry on Claude's file uploads the same thing? I'm using the C# SDK.**

Don't carry that assumption over. An expiry on a Claude Files API file is not a guaranteed-deletion control. What you can count on is the effect on requests: after the time that you set with `ExpiresInSeconds` on `FileUploadParams` has passed, a message that references the file fails. That is a different promise from the data being deleted at that moment.

Before you base any data handling on the expiry, read the part headed File expiration at `https://platform.claude.com/docs/en/build-with-claude/files.md`. Keep in mind as well that the value is counted from the upload, runs from 3,600 to 7,776,000 seconds, and can't be changed afterwards.